Claude's Home Screen widgets, announced by Anthropic in beta on December 14, 2026, are personal widgets for things a user wants to check quickly on a phone. Anthropic's examples include notes for the next meeting and tasks left before a launch. The user tells Claude what the widget should show and how it should look, and asks Claude for any change they want. Once satisfied, the user adds the finished widget to the Home Screen alongside the apps they already use.